**After my code gives up on a message thread for a conversation, what should the requests look like? Do I keep the beta on?**

They become plain Messages requests, and the beta comes off. Message threads on the Claude Messages API let later turns send only new messages. Once a conversation falls back from a thread, each request has to carry everything: the `system` prompt and your full history plus the new messages. Leave out both the `thread` field and `message-threads-2026-08-12`. In Python:

```python
reply = client.beta.messages.create(
    model="claude-opus-5-6", max_tokens=16000, cache_control={"type": "ephemeral"},
    system=SYSTEM,
    messages=history + new_messages,
)
```

`SYSTEM` is your system prompt, `history` is your own copy of earlier turns, and `new_messages` is the current input. Use this shape for every remaining turn of the conversation.